**Cost scaling and the `model:` setting in the daily-brief quickstart**

Daily-brief, the Claude Managed Agents quickstart in anthropics/claude-quickstarts that summarizes Slack channels and GitHub pull requests, did not get twice as expensive with twice the sources. In its authors' tests, doubling the sources added roughly a third to a run's cost. Those tests were run before the default model moved to Claude Sonnet 5.5. Users can trade depth for cost by changing `model:` in `agent.md`, the file whose frontmatter holds the model and tools.